"A reader who verifies everything verifies nothing" is the reason given for keeping citation tags distinct in an AI impact assessment, so that the real verification work stands out. User-supplied cites remain `[user provided]`, web finds remain `[web search — verify]`, and anything retrieved by a tool retains `[Westlaw]`, `[EUR-Lex]`, `[regulator site]` or the MCP tool's name. Removing or merging the tags is never allowed. The rule is part of Anthropic's aia-generation skill in the claude-for-legal AI governance plugin, ai-governance-legal.